A `chat_messages` entry in the Claude Compliance API represents one message of a Claude Enterprise chat, as returned by Get chat messages. It has an `id`, a `role` of `user` or `assistant`, a `created_at` timestamp and a `content` array of blocks. Files and artifacts are listed apart from `content`, in `files`, `generated_files` and `artifacts`, and any of those three can be `null`. The entry below omits them.

```json
{
  "id": "claude_chat_msg_01VnBPkLmtj7YdW5QrXKEA8c",
  "role": "user",
  "created_at": "2026-04-10T08:09:10Z",
  "content": [
    {"type": "text", "text": "Can you help me draft requirements for our new dashboard feature?"}
  ]
}
```